**Q: I was looking through the anthropics/oncall-kit repo on GitHub and found `test-fixtures/corpus/threads/INC-2033.md`. It reads like a chat log from a real outage. Is that an actual incident someone published?**

No. The heading marks it as invented: "INC-2033 — 2026-07-01 (FICTIONAL — test fixture)". It is a test-fixture incident thread for the On-Call Kit, written in chat style. An `alerts-bot` message reports `mq-depth` firing at 15:45, and a responder, Dan Kovac, takes it. His first guess, slow upstream CI, is ruled out because pipeline durations are normal. The investigation covers the `mq.depth` panel, the coordinator logs (`grep 'lease\|lock' coordinator.log`) and the releases feed. The root cause is a retry storm, the fix is pausing retries, and the thread resolves at +31m with metrics back to baseline.